Three teams at a logistics company all need to match text by meaning. The analysts work in Python notebooks, the customer portal is written in TypeScript, and the dispatch service runs in a third language. They wonder whether they must build one shared Python service and route everything through it.

That wrapper is optional. Matching by meaning is a job for embeddings, numerical representations of text used to measure semantic similarity. Anthropic has no embedding model of its own, and Voyage AI by MongoDB is one provider. Its embeddings can be obtained in three ways: the official `voyageai` Python package, the official TypeScript client, or direct HTTP requests to the Atlas Embedding and Reranking API.

So the analysts run `pip install -U voyageai`, the portal team adopts the TypeScript client, and the dispatch service sends HTTP requests to `https://ai.mongodb.com/v1/embeddings`.